HIPAA readiness, zero data retention (ZDR), and customer-managed encryption keys (CMEK) each block the Claude Console's **Request higher limits** form on Claude Models on Google Cloud (Anthropic managed). One of the three is enough. An affected organization sees **Contact sales** on the page, or the form shows an error when the request is sent. Such an organization asks its Anthropic account representative or sales (https://claude.com/contact-sales) for higher limits. Organizations with none of the three may use those contacts as well.